Emails for Linked billing (beta, Claude API) come from Anthropic and go to the Admin and Billing members of the customer's Claude organization, the organization that pays for the app's usage. Anthropic sends one when the connection is made and one when the customer unlinks the app. It also sends one when spend reaches 80 percent of the app's spend cap, the monthly limit on what the app can bill that customer.